**Which config key enables brokered Entra sign-in for inference in Claude Desktop on 3P?**

There is one key per inference feature, and each takes the value `broker`, meaning the operating system's native Microsoft sign-in component:

* Microsoft Foundry inference provider: `inferenceFoundryAuthFlow`
* LLM gateway single sign-on: `inferenceGatewayOidcAuthFlow`
* Workforce Identity sign-in for Google Cloud's Agent Platform: `inferenceVertexWorkforceAuthFlow`
* Amazon Bedrock identity provider sign-in (through a proxy): `inferenceIdpAuthFlow`

A gateway deployment, for example, sets:

```json
{
  "inferenceGatewayOidcAuthFlow": "broker"
}
```

The gateway, Workforce Identity and Bedrock flows can use the broker only if your identity provider is Microsoft Entra ID. Brokered sign-in works on Windows and macOS, not Linux.